Aisha moved from the pricing team to customer success last week, and IT took her off the pricing team's member list. She lost the pricing roadmap doc in Claude, but she can still open the quarterly pricing deck, which puzzles her old manager.

Both results follow from how group sharing works for Claude artifacts such as docs and decks. When an artifact is shared with a group, access follows current group membership. Someone removed from the group, including through the identity provider, loses access through that group shortly after the change syncs.

A person keeps access if the artifact also reaches them another way, such as a direct share or another group. The manager should check whether the deck was shared with Aisha directly or with a different group she belongs to.